**The "Chat" and "Cowork" options are gone from my Claude message box. Did I lose Cowork?**

You didn't lose it. A message box without "Chat" and "Cowork" options means you have the new Claude experience. What Claude Cowork does, taking on complex, multi-step tasks that you hand off, is available there from any conversation, and tasks run in the cloud.

One exception matters for local work. Tasks that use files or apps on your computer still need Claude Desktop open, so leave the app running when you ask Claude to do something like organize a folder on your laptop.